**Nimble plugin for Claude: questions and answers**

*What is Nimble?*
It is a plugin offered in the Claude marketplace and described there as a web data toolkit. With it, Claude can fetch, search, scrape and crawl the live web, and can work with structured data agents, meaning extractors that return website content in structured form.

*How does the plugin reach Nimble's services?*
The toolkit connects to Nimble's cloud infrastructure via MCP and via the Nimble CLI.

*Does a user have to build extraction agents before getting structured data?*
For many sites, no. Nimble's listing states that pre-built agents cover 50+ popular websites and provide structured data extraction out of the box.

*What kinds of web search does it run?*
Searches are run by the plugin's Web Expert skill, which handles immediate data retrieval. It offers eight focus modes. Besides general search, these are coding, news, academic, shopping, social, geo and location. Geo and location are listed as two separate modes.

*Is there a shortcut for a fast lookup?*
The plugin includes a `/search` command for quick web lookups. A user checking on Python releases could enter `/search latest Python release notes`, which is the example that Nimble gives for the command.